`/tech-debt` and `/standup` are skills in the Engineering plugin for Claude Cowork, and each has its own job in the sprint retro workflow. `/tech-debt` drafts the sprint retro, drawing on the closed cycle and the team channel. `/standup` writes the on-call handoff, drawing on the week's alerts and pages. A team that wants both end-of-sprint documents runs both skills, one for the retrospective and one for the next on-call rotation.